**Export logs** is the button that starts an audit log export for a Claude Desktop deployment. It is located under **Compliance** at **Organization settings > Desktop 3P > Telemetry & updates** in the Enterprise Admin Console, and members with the Owner or Primary Owner role can use it. After clicking it, the member chooses dates within the past 180 days and clicks **Export**. The result, a zipped CSV file of events, arrives through an emailed download link that expires after 24 hours.